# Sending Versus Receiving Media in the Zoom Video SDK for Linux

According to the video-sdk skill of the partner-built Zoom plugin in anthropics/knowledge-work-plugins, the Zoom Video SDK for Linux often uses different objects for sending a medium and for receiving it. Helpers, obtained from the SDK object, control your own output. User pipes, which form Level 4 of the SDK's singleton hierarchy, deliver the raw video or share data of a particular participant.

| Medium | Starting your own | Receiving raw data from others |
|---|---|---|
| Video | `getVideoHelper()->startVideo()` | `user->GetVideoPipe()->subscribe()` |
| Screen share | `getShareHelper()->startShare()` | `user->GetSharePipe()->subscribe()` |
| Audio | `getAudioHelper()->startAudio()` | `getAudioHelper()->subscribe()` plus a callback |

Video and share are close relatives on the receiving side. `GetVideoPipe()` and `GetSharePipe()` return the same type, `IZoomVideoSDKRawDataPipe*`, and a share subscription takes a resolution and a delegate just as a video subscription does:

```cpp
IZoomVideoSDKRawDataPipe* sharePipe = user->GetSharePipe();
sharePipe->subscribe(ZoomVideoSDKResolution_1080P, new ShareDelegate());
```

Audio breaks the pattern, since raw audio is obtained from the audio helper instead of from a pipe. After `getAudioHelper()->subscribe()`, the application implements `onMixedAudioRawDataReceived()` for the mixed stream or `onOneWayAudioRawDataReceived()` for audio separated by user.

Share has a second outgoing route. Besides sharing the screen with `startShare()`, an application can supply a custom share source with `getShareHelper()->startSharingExternalSource(source)`. That call goes through the share helper, which sets it apart from custom microphone audio, custom video and the virtual speaker; those three are fields on the session context.

Outgoing chat also uses a helper, through `getChatHelper()->sendChatToAll()`.